**Q: A local stdio MCP server can't do OAuth at all, can it?**

It can. The server opens a browser, catches the redirect on a localhost port, and stores the token in the OS keychain. The auth reference in Anthropic's `build-mcp-server` skill calls this fragile, though, for three reasons: it breaks in headless or remote environments, every user has to redo the flow, and there is no central token refresh or revocation.

When OAuth is required, the reference advises leaning hard toward remote HTTP. If you must ship a local server with OAuth, `@modelcontextprotocol/sdk` includes a localhost-redirect helper, and the reference says MCPB, which packages a local stdio server with its runtime, is the right packaging so that at least the runtime is predictable.